**Yes or no: once a request finishes, is everything about my Agent Skill thrown away, the way Zero Data Retention works?**

No. Zero Data Retention (ZDR) arrangements do not cover Agent Skills, the folders of instructions, scripts, and resources that extend Claude through the Claude API. Two kinds of data are affected. The first is the Skill definition itself, and the second is the execution data produced when a Skill runs. Anthropic retains both according to its standard data retention policy. The feature is marked as not eligible for ZDR, so an organization that has a ZDR arrangement should treat Skill content and Skill execution data as falling under standard retention instead. Anthropic's API and data retention page lists ZDR eligibility feature by feature.